**Q: Would `Acme-Notes` or `café-notes` be OK as the `name` in `plugin.json` for the Claude plugin directory? I heard that any capital letter gets you rejected.**

Capitals don't get you rejected, but the accented letter does stop you. The expected pattern for `name` is lowercase letters, digits, and hyphens, up to 64 characters, starting and ending with a letter or digit.

`café-notes` contains a non-ASCII character, which blocks submission with the finding **Non-ASCII identifier**. `Acme-Notes` breaks the pattern in another way, through uppercase letters, and any such break is only a warning, so you can submit without fixing it. A name that avoids both results looks like this:

```json
{ "name": "acme-notes" }
```

Settle the name before you submit the plugin in the developer portal.